**Q: What headers go on a call to update Google data controls for a user profile?**

The documented example for the Claude API's beta endpoint Update Google-Managed Data Controls (`POST /v1/user_profiles/{user_profile_id}/providers/google/data_controls`) sends four headers:

```bash
-H 'Content-Type: application/json' \
-H 'anthropic-version: 2026-10-21' \
-H 'anthropic-beta: user-profiles-2026-09-04,google-managed-data-controls-2026-09-01' \
-H "Authorization: Bearer $ANTHROPIC_API_KEY"
```

The `anthropic-beta` header carries two comma-separated values, `user-profiles-2026-09-04` and `google-managed-data-controls-2026-09-01`. The API key is passed as a bearer token in `Authorization`. Beyond these, the endpoint accepts an optional `anthropic-workspace-id` header, which the example does not send.